# How Graphite Selected and Deployed a Model for Code Review

The developer platform Graphite builds its AI code reviewer on Claude. These practices, reported in Anthropic's customer case study, show how the team chose a model and put it to work.

1. **Build an evaluation from hard cases with known answers.** Graphite's evaluation framework ("eval") held 500 pull requests, meaning proposed code changes. Some were synthetic and some real-world, with known bugs that even experienced engineers struggled to spot.

2. **Run the leading models through it.** Graphite found that Claude alone met its standards. Lead AI Engineer Alyssa Baum said, "Claude was especially good at code understanding, which for code review is incredibly important."

3. **Test new releases.** According to Baum, eval performance skyrocketed with Claude 3.5 Sonnet, and that model identified bugs in the test dataset that the team hadn't realized were bugs.

4. **Confirm with A/B testing.** Graphite used this method, which compares alternatives against each other, to confirm Claude's superior performance.

5. **Structure the work and validate the output.** Graphite split complex code analysis into discrete steps and added multiple validation layers, including voting, chain of reasoning and self-critique, so that developers see only high-quality comments.

6. **Work with the model provider.** Anthropic's team advised Graphite on evaluation frameworks and implementation strategies in a dedicated Slack channel. Co-founder Tomas Reimers found the support helpful "for getting advice on how we should structure our evals and our code in general." When the October 2024 launch drew unexpected demand, Anthropic quickly helped scale Graphite's rate limits.